**The Dext Connector for Claude: An Introduction**

Dext is a bookkeeping automation platform. Its listing on the Claude marketplace says that 12,000+ accounting and bookkeeping firms use it. The Dext connector is the link between that platform and Claude: it brings a firm's practice data into Claude, where staff can put questions to it.

The connector is aimed at accounting and bookkeeping firms, and it works at two scales. A question can concern a single client or the firm's whole portfolio of clients. The subjects it covers are client data health, VAT and Corporation Tax (CT) positions, aged debt, workflow and team capacity.

Its stated purpose is to replace clicking through a client portfolio with asking about it, and the listing says that the answers are grounded in live Dext data. Three sample questions show the range:

- "which clients have high-severity data health issues?"
- "what's the VAT position for my practice this quarter?"
- "where did the team's time actually go last month?"

The connector reads and does not write. According to the listing, every tool is read-only: data is read from Dext and from the firm's connected accounting software, and the connector does not create, edit or delete records, post journals or file returns.

A Dext practice account is required. On compliance, the listing states "GDPR and ISO compliant" and directs readers to trust.dext.com.